A consultancy builds document-review assistants for clients with different cloud arrangements: some work through Amazon, some through Google, and some call Anthropic directly. The lead developer wants to know where a saved, reusable assistant configuration can run, and how mature the feature is.

Claude Managed Agents is offered on four platforms, and it is in beta on each of them:

- the Claude API
- Amazon Bedrock
- Claude Platform on AWS
- Claude Models on Google Cloud (Anthropic managed)

The beta header for the feature is `managed-agents-2026-04-01`. An agent here means a reusable, versioned configuration of model, system prompt, tools, MCP servers and skills. Amazon Bedrock needs separate attention, because some agent behavior works differently there. For a Bedrock client, the consultancy should check those differences instead of assuming that a Claude API setup carries over unchanged.